**Q: How do I look up when a Claude model on Microsoft Foundry is retired, and what "deprecated" means versus "retired"?**

Start with Anthropic's Model deprecations page. It defines the lifecycle terms, Deprecated and Retired among them, and the dates it gives apply to Microsoft Foundry.

Then check Deprecation history for the model you care about. Foundry can have a date of its own for a model, and when it does, Deprecation history gives it and that is the date to plan around. For example, Claude Opus 4.5 (`claude-opus-4-5`) is marked deprecated on Foundry. You would read its dates on Model deprecations and then see whether Deprecation history lists a Foundry-specific one.